**How to tell that a first Claude Code login worked**

A finished login in Claude Code is confirmed in the terminal, which prints `Login successful` and waits for `Enter` before going on. The sign-in itself takes place in a browser window that Claude Code opens on first launch, unless something like an approved API key or a previous sign-in lets it skip that step. To start the sequence after installation, type this command in the terminal:

```bash
claude
```